**Are plugins a Claude Code-only thing? A colleague says ours could be installed in Cowork too.**

Your colleague is right about the format. The same plugin format that Claude Code uses also installs on claude.ai and in Cowork.

The catch is that a different set of components loads on those surfaces. In Claude Code, a plugin is a directory that can hold components such as skills, agents, hooks, and MCP servers, so don't assume everything in your plugin will load on claude.ai or in Cowork just because it installs. To see which components are supported there, check the component support table in "Plugins on claude.ai and in Cowork" on claude.com.